`"omitted"` is the default value of `thinking.display` on Claude Fable 5.2, and it leaves the text of progress updates empty. Those updates, in which the model describes its findings and its next step between tool calls, arrive as progress-update `thinking` blocks rather than as `text` blocks. A client built to show only `text` blocks can therefore appear silent across a long agentic turn, even when Claude Fable 5.2 has written updates along the way.